**Decision guide: retry, catch, or change the request with structured outputs on Claude Opus 5.6**

Structured outputs make Claude's JSON answer follow a schema, and strict tool use does the same for tool input. When such a request to Claude Opus 5.6 goes wrong, the symptom determines the response.

**A 429 or 529 error: retry.** The API can return either status while compiling a JSON output schema.

**Stop reason `schema_enforcement_failed`: discard, then retry a limited number of times.** This rare outcome means the response missed the schema. On Amazon Bedrock, expect an error in its place. Code carried over from Claude Opus 5.5 or earlier Opus models, Claude Sonnet 5.5, or Claude Sonnet 5 hasn't seen this value, so install the latest SDK version.

**Mismatches or invented values on incomplete input: change the schema.** If a required field has no answer in the input text, Claude Opus 5.6 might fabricate one or fail the schema, and further attempts might not help. Mark the field optional or let it be `null`. Any prompt that requests `null` needs a schema that accepts it.

**An exception from `client.messages.parse()`: catch it.** The Python and TypeScript versions of this method can raise a JSON error.

**A tight token budget: raise `max_tokens`.** The output tokens used can exceed those returned. Estimate the output with thinking included, then allow roughly twice that.

**A quiet stream: wait longer.** Output comes in larger chunks, with gaps of up to 30 seconds, so increase short idle timeouts.

**A streamed tool call lacking `content_block_stop`: throw it away.** Don't run it or send it back. Such a stream can close with an `error` event.